**Q: How does the code-modernization pane decide that many agents are hitting the same problem, and when will it tell me?**

A: The fleet view of the plugin's live pane compares failures with paths, numbers and quoted values folded out, and folds together one cause that words itself differently per command. It lists a shared failure with an example of what the failing calls were aimed at. A bare exit code or a malformed call is not counted as a cause.

The transcript reports the failure once it is a pattern for a fleet that size (three agents, or one in twenty), and once more if it spreads fivefold. The plugin's reasoning is that one cause across agents belongs in the playbook, not in each agent.